An engineering manager, Adaeze, notices some agent activity in GitHub and asks which of her team's users it was done for. The developer's answer so far has been to compare timestamps by hand. Vaults in Claude Managed Agents remove the guesswork. A vault is a per-user container of credentials, and its `metadata` dict typically holds the app's internal user ID. In Python:

```python
from anthropic import Anthropic

client = Anthropic()
vault = client.beta.vaults.create(
    display_name="Cookbook demo user",
    metadata={"internal_user_id": "u_demo_001", "team": "engineering"},
)
```

After the user's GitHub credential is attached to that vault, a session created with `vault_ids=[vault.id]` on `client.beta.sessions.create` sends everything the agent does against the GitHub MCP (Model Context Protocol) server through that credential. Because the metadata ties the vault to one end user, the team's own audit records can show exactly who the agent was acting for, here `u_demo_001`.